**Naming rule in Claude Code mods**

Command names, tool names, subagent type names, and pane names in Claude Code mods follow one rule, which also covers the `id` of a placed row and the `scene` of a backdrop. They may contain letters, digits, `_`, and `-`, and they may be up to 64 characters long. A name like `build_status-2` fits the rule, while `build status` doesn't because of the space.